**`Anthropic::BedrockClient.new` in Ruby**

`Anthropic::BedrockClient.new` creates the Ruby client for Claude on Amazon Bedrock (`bedrock-runtime`). Called with no arguments, it resolves the region from the `AWS_REGION` environment variable. Called with `aws_region: "us-west-2"`, it uses that explicit value. Requests use `client.messages.create` with a model ID prefixed `global.` (global endpoint) or `us.` (US regional endpoint, CRIS). Claude Opus 4.6 needs an SDK version from before API version `2026-10-21`.

```ruby
require "anthropic"

client = Anthropic::BedrockClient.new(aws_region: "us-west-2")

message = client.messages.create(
  model: "us.anthropic.claude-opus-4-6-v1",
  max_tokens: 256,
  messages: [{role: "user", content: "Hello, world"}]
)
```